Owen runs a bicycle shop and dislikes setups that ask him to generate a secret code and copy it into a settings box. He would like to give his AI assistant a lasting memory, and he asks how much fiddling the connection involves.

For Vertiso Memory, a plugin in the Claude marketplace, the listing describes a short process. The user connects by adding the server URL. Client registration and sign-in then happen in the browser, with no API key to paste. One condition applies: Vertiso Memory works with any OAuth-capable MCP client. MCP is the protocol over which Vertiso Memory exposes its tools, the client is the app that connects to the server, and OAuth is an authorization standard. Owen therefore needs to check that his app is an MCP client with OAuth support, and then add the URL.